**When the legacy system rejects a test input**

An input that the old system will not accept is investigated, by running the legacy loader by hand, and then dropped with a recorded reason in the `leftOut` list of `test-runs.json`:

```json
"leftOut": [ "F17: the legacy loader refused it (duplicate keys)" ]
```

A side that rightly produces no file gets an empty placeholder, which gives a person a difference to approve. Such approvals survive later runs: `fresh-cases.json` and each human-added `approvedDifference` are retained while new inputs are added. Claude handles these cases under `/code-modernization:modernize-verify` in the Code Modernization plugin.